A Claude Console account is the account through which an organization uses and pays for the Claude API, the playground and Claude Code. Billing on such an account takes one of two forms. Most organizations pay with prepaid usage credits, which they buy before they use the API. Organizations that have an invoicing arrangement, set up through Anthropic's Sales team, skip the upfront purchase and are billed monthly instead.